**Q: What does `eligibility_list_not_found` mean? Getting it from the Claude API's User Profiles beta.**

It means that no version of an eligibility list that your organization can read has the ID you gave. The error code belongs to the Claude API's Eligibility Lists endpoints and comes with HTTP status 404. Its `details` is a `BetaEligibilityListNotFoundErrorDetails` object:

```json
{"error_code": "eligibility_list_not_found"}
```

Look at the error code as well as the status, because `eligibility_list_file_retired` also uses HTTP status 404. That other code has a different meaning: the version's file has been retired.